NDA triage halts when the playbook for the company's side reads `[Not configured]`; the user is told to run `/commercial-legal:cold-start-interview --side <side>` first. When the side is configured, Claude reads either `### Sales-side playbook` or `### Purchasing-side playbook`, whichever matches, and states the side in its output so that a reviewer can see which playbook governed the result. These are instructions from the `nda-review` skill in Anthropic's claude-for-legal commercial-legal plugin.